A summary can only stand in for the messages that Claude was given to summarize. If 12 messages were sent and the history has reached 16 when the result is used, the last four are not covered and have to survive the swap. The application can tell the two groups apart only if it wrote down "12" when the request left. For this reason, background compaction (a beta feature of the Claude API) starts by sending the current history in the compaction request and recording its message count.